**Confirming that a repo was attached to a running agent**

When an agent in Claude Managed Agents seems unable to find a repository, the session object is the place to check the setup. A session is the running agent instance inside an environment, and fetching it shows how it was assembled. The agent configuration appears in the `agent` object, and the environment's ID appears in `environment_id`. Attached repos, along with attached files and memory stores, are listed in the array named `resources`.